**Running order and technical content: "How Anthropic and Asana transform work at scale with AI agents"**

This webinar from Anthropic and Asana proceeds in three parts.

1. **One company's path.** Tony Chang, who is AI Studio Product Lead at Asana, speaks first. His subject is Asana's real-world journey, which began with early AI experimentation and prototypes and led to production-ready AI systems, including AI Studio with agentic workflows.
2. **Patterns across customers.** Janak Sevak of Applied AI at Anthropic speaks next. Chang's part follows a single company, while Sevak's part draws its patterns from numerous customer implementations.
3. **Questions.** A live Q&A concludes the session. Both Chang and Sevak take part, and the questions concern implementing AI agents at scale.

Two of the webinar's listed learning topics concern how agents are built and how they are put into service. The first, agent architecture in practice, looks at design patterns that work and at when to use each approach. Orchestrator-worker models are the pattern given as an example.

The second, enterprise deployment realities, turns from design to rollout. It covers the resilience of infrastructure, pathways to compliance, and the considerations that global organizations face as they scale.